Reusing logs from a different model seems like a quick way to test a move to Claude Opus 5.5 or Claude Haiku 5.5, both of which have preserved thinking on the Claude API. If the logging model lacked that feature, the replay will never reveal a prefix break, meaning a mismatch between a thinking block and the history before it, so the test conversations must be recorded on the model being adopted. Blocks from the other model are missing the thing the API verifies, the conversation record.